Marta runs a small logistics company's engineering team, and their MCP server is tied to a domain the company owns. She wants each release published to the MCP Registry, currently in preview, without anyone typing commands on a laptop. DNS authentication in a GitHub Actions workflow fits her case, because the `mcp-publisher` CLI logs in with a domain name and a private key kept in a secret.

Two steps at the end of the job do the work:

```yaml
- name: Authenticate to MCP Registry
  run: ./mcp-publisher login dns --domain example.com --private-key ${{ secrets.MCP_PRIVATE_KEY }}

- name: Publish server to MCP Registry
  run: ./mcp-publisher publish
```

The value `example.com` is only a placeholder, so Marta must swap in her own domain name before the workflow runs. The `MCP_PRIVATE_KEY` secret holds her Ed25519 private key. The login comes first and the publish command follows it.